Wen runs the internal platform for a media company that uses Claude Code through Microsoft Foundry. She wants to try each new model with a small group first and decide herself when the other two hundred developers switch.

Pinning model versions gives her that control. Organizations deploying Claude Code through Amazon Bedrock, Google Cloud's Agent Platform, Microsoft Foundry, or Claude Platform on AWS should pin specific versions with these variables:

- `ANTHROPIC_DEFAULT_FABLE_MODEL`
- `ANTHROPIC_DEFAULT_OPUS_MODEL`
- `ANTHROPIC_DEFAULT_SONNET_MODEL`
- `ANTHROPIC_DEFAULT_HAIKU_MODEL`

Wen sets each one to the specific version she has chosen and updates it when she is ready to move users on. If she left them unpinned, model aliases would resolve to Claude Code's built-in default for that provider, a default that can trail the newest release and might not be enabled in her account yet.